A safety associate is building the form that clinics will fill in after a participant suffers something grave, such as a life-threatening reaction. Which fields belong on it?

Anthropic's clinical-trial-protocol skill sets out the contents of a serious adverse event (SAE) report form in subsection 8.3.6 of the protocols it drafts:

- Participant study ID, initials, age and sex
- Event term, start and stop dates, and outcome
- The seriousness criterion met (death, life-threatening, hospitalization, etc.)
- Severity as a Common Terminology Criteria for Adverse Events (CTCAE) grade
- Relationship to the intervention
- Expectedness: expected or unexpected
- Action taken with the intervention: held, reduced, discontinued or none
- Concomitant medications and procedures
- An investigator narrative of the event, clinical course and outcome

Follow-up reports are submitted as new information becomes available, and a final report comes when the SAE resolves or stabilizes. The skill's output remains a preliminary protocol, not regulatory advice.